`resumption-2026-10-08` is the beta header for Resumable Messages, which launched in beta on December 22, 2026. With this feature, a Claude API response can return a resumption token when it stops in any of three ways: at `max_tokens`, at the server timeout, or with `pause_turn`. The client can then send the complete blocks back along with the token, and Claude continues from where it stopped.